**How a download can turn into an upload**

A page makes the browser save a file. If the folder it lands in is also the folder approved for uploads, that file can now be sent out through a form. This is why an application using Claude's browser use tool (`browser_toolset_20260801`) should never allowlist its download directory for uploads. The allowlist itself is needed because upload paths are written by Claude amid untrusted page content, and with no restriction a hostile site could have any executor-readable file delivered to itself. Both warnings apply to the `file_upload` member.